A retailer's product-description generator, written in Java, chooses its Claude API version in an interceptor, code that handles each request before it is sent. Following an upgrade to the Claude Java SDK release for API version `2026-10-21`, a test shows the outgoing version header holding two values where it used to hold one.

In this release the client puts the default `anthropic-version` header on the request before interceptors run, whereas the v2 backend added it afterward. `putHeader` therefore places a second value beside the default. `replaceHeaders` is the call that fits, because the interceptor's version has to take the default's place:

```java
// Before
request.toBuilder()
    .putHeader("anthropic-version", version)
    .build();

// After
request.toBuilder()
    .replaceHeaders("anthropic-version", version)
    .build();
```

Here `version` is the API version the interceptor wants to send.